**Q: Who controls which network destinations Claude Science can reach, the org or each user? And can people bring in work they did under a different login?**

The Compliance API answers both through `GET /v1/compliance/organizations/{organization_id}/settings`.

For the network question, look at `claude_science_managed_network_allowlist_enabled`. True means the organization manages the network allowlist for the standalone Claude Science desktop app. False doesn't mean there is no allowlist: it means each member manages their own.

For imports, check `claude_science_local_work_import_enabled`. It reports whether members can import Claude Science work into their account in the organization, and it applies to work saved on their computer under another sign-in.